**Whether setup needs a token when MCP tunnel renewal asks for it**

Sometimes renewing the server certificate of a Claude Enterprise MCP tunnel requires another setup run first. For a certificate authority (CA) that you created, that run takes no token. For one that the setup component created, it needs a new token. Follow setup with a second renewal attempt, and expect a skip if setup has issued a fresh certificate. The log lines that call for this procedure are `run init first` and `setup did not finish the change to a new CA`.